A backend developer, Ngozi, had Claude pull records from her team's issue tracker through a connected tool and summarize the open bugs. She wants to send the conversation to a teammate, and she wonders whether the link will dump every raw record the tool returned.

It won't. Her connection uses MCP (Model Context Protocol), and Claude treats MCP integrations in a specific way when a chat is shared. The raw data retrieved from MCP tool calls remains hidden in the shared snapshot, and the underlying tool call data stays private.

The snapshot still includes the messages sent before sharing, along with any artifacts, so her teammate can read the bug summary that Claude wrote. Ngozi shares as usual by clicking "Share" in the upper right corner of the chat and then "Copy link."